Priya sprained her wrist and finds long instructions painful to type, so she has been recording voice memos on her phone and pasting the text into her terminal. The Claude Code CLI makes that detour unnecessary with voice dictation, which transcribes speech live into the prompt input. She can type a file name, speak the explanation, and type a correction, all in one message.

She turns it on with a command:

```
/voice
```

There are two ways to record. In hold mode, the default, she holds a key while speaking. In tap mode, she taps once to start and taps again to send, which suits a sore wrist. Dictation needs a Claude.ai account and a local microphone, so it does not work in cloud sessions or SSH sessions.